A key name in `_meta`, the metadata field of the Model Context Protocol (MCP) 2026-07-28, has two segments: an optional prefix and a name. A prefix MUST be dot-separated labels followed by a slash. Each label MUST start with a letter and end with a letter or digit, and its interior can hold letters, digits or hyphens. Reverse DNS notation SHOULD be used, so `com.example/` is preferred over `example.com/`. The name, unless empty, MUST begin and end with an alphanumeric character (`[a-z0-9A-Z]`) and MAY contain hyphens, underscores, dots and alphanumerics in between.